**Q: Once my call list is done, does it suggest what to do next? I don't want a long menu, or to be pitched something I already turned down.**

A: The closing is short by design. The `call-list` skill in Anthropic's Small Business plugin ends with one line on what was built, then the single most relevant next step with its trigger phrase. That step is usually "write this outreach" (`outreach-composer`), for leads that need email instead of a call. Up to two other offers may follow: "fill my funnel" (`/grow-pipeline`) and "update the CRM" (`crm-autopilot`). Three offers is the maximum, and the skill skips anything you declined earlier in the same session.